The re-ranking process with Claude, as laid out in the Claude Academy course on Claude with Google Cloud's Vertex AI, has four steps:

1. Run the existing hybrid search, which uses a vector index and a BM25 index.
2. Merge the results as before.
3. Send the merged results to Claude with a re-ranking prompt.
4. Get back a reordered list of the most relevant documents.

The first two steps are the hybrid pipeline already in place, and the last two are what re-ranking adds.